**Counting the words in the wrong text**

A linguistics graduate student is building a tool that tallies how often `claude-opus-5-6` hesitates or backtracks while solving riddles. The script counts phrases in the reasoning text that the Claude API returns, and the numbers are going into a paper.

The script is measuring a summary. The text in a thinking block isn't what Claude thought word for word. A different model reads Claude's full thinking and writes a condensed version that keeps the key ideas. It serves well for following the line of argument, but its wording comes from the summarizing model.

Changing the `display` value, which controls how much reasoning is shown, won't help, as none of its values returns the raw thinking. Needing the raw text is rare, and the route for that case is to contact Anthropic sales at sales@anthropic.com.